A new hire at a fund administration platform reads that the team is "training Claude" on limited partnership agreements. He assumes this means attaching sample summaries to each API request and starts writing code to do so.

The team means fine-tuning, which works on the model itself. Performing fine-tuning retrains the model on a curated dataset and adjusts its weights and parameters. Here the dataset holds partnership agreements where earlier summaries were inadequate, each alongside a corrected summary.

The retraining has two aims. It helps Claude adapt to the specific requirements of the team's legal domain, and it improves Claude's ability to summarize documents according to the team's own standards. The new hire's work therefore moves to Amazon Bedrock, since fine-tuning Claude is currently available only there.